Anthropic reported that 14,000 Salesforce sellers were using a new sales plugin for Claude in their work at the time it was announced. It also named three of its customers, Siemens, GitLab, and Legora, as having deployed the plugin to their organizations. Those adoption claims appeared in the beta announcement of Salesforce in Claude.